Three teams at a craft brewery group share one Claude Platform organization. Each has Claude run code on its own data, covering fermentation logs, taproom sales and delivery routes, and none of the requests include web search or web fetch. The finance lead wants to know whether every team gets its own free running time.

The allowance for the code execution tool belongs to the organization: 1,550 free hours of usage per month, which the three teams draw on together. Usage beyond 1,550 hours is billed at $0.05 USD per hour, per container. If the teams' containers total 2,000 hours in a month, the 450 extra hours cost $22.50, separate from token charges.

This time-based billing applies only when a request includes neither `web_search_20260209` (or later) nor `web_fetch_20260209` (or later). With either one included, code execution adds no charge beyond tokens.